**Retrospective: the duplicate-detector prompt that looked better**

Consider a team whose Claude API app reads a new bug report, labels it duplicate or not, and writes a short note explaining the label. The eval had 60 labeled cases: 20 duplicates (positives) and 40 unique reports (negatives).

**What happened.** A rewritten prompt scored 51 of 60 against the old prompt's 50 of 60, and the team shipped it. The breakdown came later:

| | Old prompt | New prompt |
|---|---|---|
| Duplicates caught (recall) | 16 of 20 | 12 of 20 |
| Flags that were correct (precision) | 16 of 22 | 12 of 13 |
| Unique reports wrongly flagged (false-positive rate) | 6 of 40 | 1 of 40 |

**First cause: one number.** The new prompt won on accuracy by exchanging recall for precision and lowering the false-positive rate, and the overall score concealed both shifts. Including labeled positives and negatives was correct. Folding them into a single pass-rate was the error.

**Second cause: one grader for two output shapes.** Each input's output must become a score or a pass/fail, by a method suited to whether the output space is constrained or open-ended. Exact match was right for the label, which comes from a closed set. The note is free-form prose, yet it was graded by checking for the word "duplicate", chosen because that check cost nothing.

**Changes.** The label keeps its programmatic check, the cheapest method that truly measures it, and its results are now split by metric. The note moves to a judge, a grader that reads and assesses the text, since the quality of an explanation needs judgment and price should not override that.